**Q:** I typed `CreateKey` and `DeleteKey` into my policy for external keys on Claude Platform on AWS, following the pattern of the other resources. My reviewer flagged them. What are the real names?

**A:** External keys break that pattern. The create route uses the verb `Register`, and the delete route uses `Disable`. With the `aws-external-anthropic:` prefix, the IAM actions are:

```text
POST   /v1/organizations/external_keys       RegisterKey
GET    /v1/organizations/external_keys       ListKeys
GET    /v1/organizations/external_keys/{id}  GetKey
POST   /v1/organizations/external_keys/{id}  UpdateKey
DELETE /v1/organizations/external_keys/{id}  DisableKey
```

Replace `CreateKey` with `RegisterKey` and `DeleteKey` with `DisableKey`. Those two names also fall outside `Create*` and `Delete*` wildcards, so list them explicitly. CloudTrail classifies all five actions as Management events, which are control-plane operations.